**The agent is fixed, but open sessions are not**

Once the agent, its coordinators and the way new sessions start have all been dealt with, one group remains outside the approval requirement: sessions opened earlier. Agent updates don't extend to them in the Amazon Bedrock beta of Claude Managed Agents, whether they belong to the agent itself or to a coordinator that has it on its list. The remedy is to archive every such session and start a fresh one.